For @Claude to reach any tool from Slack, it needs an identity and service-account credentials of its own, because its starting point is no access at all. An Owner in the Claude organization supplies these and decides whether they cover the Slack workspace or only particular channels. The set of credentials provisioned for Claude Tag in this way is known as an "access bundle".